Producing separate stakeholder and technical documents for Confluence is one of the stated purposes of a plugin in the Claude marketplace on claude.com. The same listing says the plugin is also for planning engineering spikes within a timebox, a fixed limit on time, and for tracing evidence to the decisions it leads to. The plugin described this way is Engineering Spikes, which is made by Lex from SigmaStudioz.